# Decision guide: which Claude Code hook event should send your alert?

Claude Code hooks are shell commands that run on lifecycle events, and a hook's `matcher` field restricts it to some occurrences of its event. To build an alert, first decide what should trigger it, then use the event whose matcher filters on that.

**Alert on a kind of notification: use `Notification`.** Its matcher filters on notification type: `permission_prompt`, `idle_prompt`, `auth_success`, `auth_storage_failure`, `elicitation_dialog`, `elicitation_url_dialog`, `elicitation_complete`, `elicitation_response`, `agent_needs_input`, `agent_completed`, `quota_auto_resume_fired`, `quota_auto_resume_stale`, `quota_auto_resume_disabled` and `plugin_notification`.

**Alert on a kind of error: use `StopFailure`.** The matcher is an error type: `rate_limit`, `authentication_failed`, `oauth_org_not_allowed`, `account_on_hold`, `billing_error`, `invalid_request`, `model_not_found`, `server_error`, `max_output_tokens`, `cloud_credential_error` or `unknown`.

**Alert on an interruption: use `Interrupt`.** Here the matcher names the interrupt source, with values `user`, `session` and `system`.

**Alert on a change of model: use `PreModelSwitch` or `PostModelSwitch`.** Both compare the matcher with the canonical name of the model the session switches to. Use an exact name such as `claude-opus-5`, alternatives such as `claude-opus-4-6|claude-opus-5`, or a regex such as `.*opus.*`.

This macOS example raises a desktop notification only for the `permission_prompt` type:

```json
{
  "hooks": {
    "Notification": [
      {
        "matcher": "permission_prompt",
        "hooks": [
          {
            "type": "command",
            "command": "osascript -e 'display notification \"Claude Code needs your attention\" with title \"Claude Code\"'"
          }
        ]
      }
    ]
  }
}
```